Provider-selection environment variables for Claude Code have no effect in Code tab sessions on third-party (3P) Claude Desktop deployments. Version v2.9939.2 (2026-09-24) made these sessions ignore every such variable, whether it is set in the user's own environment or in the app's Settings. Most of them had already been ignored before that release. The managed configuration alone selects the inference provider.